**Hi! Our QA group has 14 people and we'd love everyone to try the new "log in with Claude" flow before launch. Can I add them all as testers?**

Not all at once. The **Test users** list of a Sign in with Claude OAuth app (beta) has room for up to 10 people, so your 14 won't fit at the same time. The list matters because a new app starts in testing, where only its test users can sign in, and the person who created the app is already a test user. To add someone, open the app's **Settings** tab in the Claude Console, find **Test users**, enter the person's Claude account email address, click **Add**, and then click **Save changes**.